Finding a long-standing customer missing from the newest eligibility list doesn't mean a Claude Platform company has lost the ability to give them zero data retention (ZDR). What counts is whether that end customer qualified at the moment the company first served them with ZDR, unless Anthropic says something different. One model has a dated condition: eligibility must hold the first time the customer is served with ZDR on or after February 1, 2027. That model is Claude Opus 5.6.